List permissions check out, and older models work, but a sailing-weather app's forecast-briefing agent still won't save with the latest Claude model. The team hosts its own agent server and calls Claude through AWS.

On a self-hosted Claude Managed Agents server with `inference.provider` set to `bedrock`, a readable model list isn't always enough, because Amazon Bedrock can list a model under another ID. One case involves inference profiles: if none of the newer model's profiles has an ID that starts with the server's configured `model_id_prefix`, the server may not find the model. Saving the agent then fails with `model is not supported`.

The fix is to map the model ID in the server's settings and restart the servers. The agent definition keeps naming the model by its Claude API ID, since the server translates that ID for the provider.